**How do I run a slash command through the Claude Agent SDK, and does the skill have to be in my `skills` option first?**

Begin the prompt string with `/<name>`. The `skills` option has no effect on dispatch, so a user-invocable skill runs this way even if your `skills` list leaves it out. Watch out for commands that act on conversation history: `/compact`, for instance, needs prior messages to work with. Have a conversation first, then continue it. In TypeScript, the follow-up query looks like this:

```typescript
for await (const message of query({
  prompt: "/compact",
  options: { continue: true, maxTurns: 1 }
})) {
  console.log(message);
}
```